A wine-pairing app reads the user's cellar list through its own function and lets Claude search the web for tasting notes. One response asks for the cellar list and leaves a search without any result. The developer considers running the search through another provider to fill the gap.

No substitute is needed. A `server_tool_use` block lacking a result block is a server tool call that the Claude API has yet to complete. The app runs only the client tool, the cellar function that it owns, and sends a follow-up request whose user message holds just the client `tool_result` blocks, with the `tools` array unchanged.

For a server tool that Claude called directly, the API executes it on that follow-up request. The next response then opens with the server tool's result block. Adding text after the results would instead end the turn early and cause a 400 error.